**Q: Here's a puzzle. I'm watching a project through the Claude Compliance API, its remote sessions keep getting new messages, and yet `updated_at` hasn't budged. Why would that be?**

That is how the field works for this kind of project. `updated_at` is the project's last update timestamp, given as a date-time in the project details. A project whose conversations are remote sessions has `is_coordinated` set to true, and in that case `updated_at` moves only when the project's own record changes. A message in one of its sessions does not move it. The timestamp on your coordinated project tells you when the project record last changed, so it can stay still while the sessions inside it remain active.